A general counsel set up one of Anthropic's legal plugins last month and is now installing a second one for disputes. She wonders whether she must describe her company again from the beginning.

She does not. The `/cold-start-interview` skill of the litigation-legal plugin, in Anthropic's claude-for-legal GitHub repository, first looks for a shared company profile at this path:

```
~/.claude/plugins/config/claude-for-legal/company-profile.md
```

If the file exists, the skill tells Claude to read it and show a one-line confirmation: "You're [name], [practice setting], at [company], [industry], operating in [jurisdictions]. Right? (Or say 'update' to change the shared profile.)" Once she confirms, the interview skips the company questions and goes straight to the plugin-specific ones. If a detail has changed, she answers "update" to revise the shared profile.